A tech lead oversees a Claude Code plugin that has passed 120 files, with six developers contributing. Business rules, calls to outside services and small helpers are tangled together, and reviews keep stalling over where new code belongs.

Layered architecture is the pattern that the plugin-structure skill in the plugin-dev plugin (anthropics/claude-plugins-official) recommends for large plugins (100+ files), multiple developers and clear separation of concerns. Each directory becomes a layer with one role. `commands/` is the user interface layer, `agents/` is the orchestration layer and `skills/` is the knowledge layer. Shared code in `lib/` is split three ways: `core/` for core business logic, `integrations/` for external services and `utils/` for helper functions.

```
plugin/
├── commands/
├── agents/
├── skills/
└── lib/
    ├── core/
    ├── integrations/
    └── utils/
```